Origin is the term for the identifier of an organization's Access Transparency log, the beta transparency log that Anthropic serves through the Compliance API. It has this form:

```
axt.anthropic.com/<your organization UUID>
```

The value stays the same for as long as the organization exists. It appears in every checkpoint, the short signed text document that Anthropic publishes when the log grows, next to two other values: the log's current size and the root hash that commits to every leaf (each leaf being one event).